**Fixing a Claude Tag federated connection in a guest or Slack Connect channel**

A federated connection in Claude Tag that fails in a channel with guests or a Slack Connect channel has two possible fixes. If the guests, or the other company's people, should be able to have Claude use everything in the bundle that holds the connection, an admin attaches the bundle in the way such channels require, and the request is then made again in a new thread. If they shouldn't, or if Claude can't use federated connections in that channel, ask from a channel that has no guests and isn't shared.